A consultant looks after two clients who both rolled back self-hosted Claude Managed Agents: a furniture-assembly manual writer on Kubernetes and a pub-quiz scoring bot on Docker Compose. Both are past the waiting conditions, meaning neither runs 0.17.x or earlier and neither restored a backup within its idle limit. Which setting resumes file expiry for each?

The feature is idle cleanup, which deletes a session's `/workspace` files after a set idle time. Its setting differs by platform:

| Platform | Setting | File |
| --- | --- | --- |
| Kubernetes | `dispatcher.retentionDays` | Sandbox values files |
| Docker Compose | `CMA_SANDBOX_WORKSPACE_KEEP` | `.env` |

For both clients, he edits the files of the release that is running now and enters the value written down during the rollback. If the `.env` line was added for the rollback, he deletes it instead. He copies wanted session files beforehand, since sessions past the limit can lose them within minutes.